An outdoor club's volunteer webmaster is putting together a page of trail suggestions. She wants to see what a web search turns up, but she needs the results in a form that her program can read, since copying links from a browser by hand is slow.

The Bright Data plugin for Claude Code has a search ability that fits. It can search Google and return the results as structured JSON, a text format that organizes data into named fields that code can process. She doesn't have to write the search request herself. In Claude Code she gives a prompt such as "Search Google for 'best hiking trails in Colorado'", and the plugin provides structured search results. The plugin is listed in the Claude marketplace, where search appears among the areas that its skills span.